**I've built a few Zoom integrations before. For syncing an outside knowledge base to Virtual Agent with the Zoom plugin, I pick how the sync will work before setting up OAuth, right?**

Right. The "Virtual Agent Knowledge Base Sync Pipeline" in the partner-built Zoom plugin for Claude (GitHub repository anthropics/knowledge-work-plugins) makes the sync mode its first step. On one side of that decision are sitemap, link-discovery or manual URLs, and on the other side is a custom API connector. Step two is authentication: you configure an S2S (server-to-server) OAuth app along with the required scopes. Only after those two steps does the typical flow move on to pulling content from your external system for the Zoom Virtual Agent knowledge base.